The 463-problem count is the basis for Anthropic's SWE-bench Pro comparisons that involve Claude Fable 5.2. It starts from the 478 problems used for Claude Opus 5.5 and removes 15 whose reference solution fails without network access, since the Fable 5.2 runs were graded in containers that had none. Claude Fable 5.1 and Claude Opus 5.5 figures shown beside Fable 5.2 were graded with network access. The problem set is therefore matched across these models, but the grading setup is not.